**The `logging` module in a Python MCP server**

Python's standard library `logging` module is the recommended way to log from a Model Context Protocol (MCP) server. It writes to stderr, so it is safe in STDIO-based servers, where stdout must not be used. The pattern is to create one logger per module with `logging.getLogger(__name__)` and call that logger from the server's tools in place of `print()`.

```python
import logging

logger = logging.getLogger(__name__)

logger.info("Processing request")  # writes to stderr
```